To make Claude ask for a texted code at sign-in, use a web browser, the only place the setting can be enabled. After signing in at claude.ai, open the bottom-left profile icon, then Settings > Account. Click "Set up" next to Text message codes, give a mobile number you expect to keep, click "Text me a code," type the six digits that arrive, and click "Confirm." Success shows a message starting "Two-step verification is on." This feature, two-step verification by text message, is for Free, Pro, Max, Ultra, and Team plans, not for Enterprise-plan organizations or ones that require single sign-on (SSO).